**Q: So banks run an analyst's model through Crunched before the VP sees it? Is that how the error check gets used?**

Yes. Customers use the error check in Crunched, an AI Excel analyst built on Claude, as a review layer between analysts and VPs (vice presidents), with Crunched handling the first-pass model review. It analyzes Excel models of any size for linking mistakes, logical flaws and methodology errors specific to finance. Anthropic's case study on Crunched says this saves iteration cycles, reduces embarrassing moments for analysts and gives VPs more confidence in the work they receive. For one investment banking team, first-pass reviews that typically required VP oversight took minutes.